Claude Opus 5.5 in Claude Cowork can rebuild a slide deck it has already made so that the deck leads with a different idea. The user asks for the reorder in a follow-up prompt, for example: "Rebuild the slide deck so it opens with the surface results (mountains, trenches, earthquakes) and gets to boundary types second. Keep it to 9 slides." The file output stays complete on the rebuild.